**One team uses Microsoft Foundry, another uses Claude Platform on AWS, a third uses Google Cloud. Does fallback credit work everywhere, and are there differences?**

Fallback credit, which bills a retry on another model at cache read prices when it sends a refusal's token, has beta availability (header `fallback-credit-2026-07-01`) on all of these:

- Claude API
- Claude Platform on AWS
- Microsoft Foundry
- Amazon Bedrock
- Amazon Bedrock (bedrock-runtime)
- Claude Models on Google Cloud (Anthropic managed)
- Claude Models on Google Cloud (Google managed)

The difference to note is how the token is bound. Amazon Bedrock and the Google managed form of Claude Models on Google Cloud have no workspaces, so the token there is bound to your caller identity. Ask the Google Cloud team which form it uses. Some cloud platforms can also omit the `fallback_has_prefill_claim` flag from a refusal.